**Q: As I understand it, code in the Anthropic TypeScript SDK is supposed to leave the caller's request alone and let the API do its own validation. Have I got that right?**

That matches the review instructions. REVIEW.md in anthropic-sdk-typescript has reviewers report as Important a client-side copy of validation that the API does. It gives the same level to code that validates, reorders, defaults or drops part of a request the caller built.

A related rule concerns values the SDK has never seen. Code that fails on an enum member, union variant or field that this version of the SDK does not know is also reported as Important.